`exam-forecast` passes its results to three other skills in the law-student plugin of Anthropic's claude-for-legal repository. The outline-builder skill uses forecast weights to decide outline depth, going deeper on heavy topics. The flashcards skill generates more cards for forecast-heavy topics. The irac-practice skill takes forecast topics as the subject areas for its practice hypos, the hypothetical fact patterns a student analyzes in IRAC (issue, rule, application, conclusion) form.